To understand what case a finished deck is making, a reader needs to follow how its argument develops from one slide to the next. Claude can read the whole presentation and produce a slide-by-slide summary of that argument. A person who wants such a walkthrough of an existing PowerPoint file can ask for it in the Claude for PowerPoint add-in.